Priya, a platform engineer, maintains a Claude Code plugin that so far holds one set of review instructions. Her team now wants automatic formatting, a security checker and database access in the same package, and she is unsure how the pieces fit together.

A Claude Code plugin is built from components, such as skills, agents, hooks and MCP servers, and each of her requests maps to one of them. Every component has three things:

- a default folder in the plugin, such as `skills/` or `agents/`
- an optional manifest key in `.claude-plugin/plugin.json` that replaces or adds to that folder
- a name the user sees, such as `/my-plugin:review` for a skill

Priya can put each new file in its default location and leave the manifest keys alone. She needs a key only to change where a component lives. No component type is required, so she adds only the ones her team uses.